**Q: My habit for classifiers is a tiny `max_tokens`, since the label is one word. A reviewer flagged that when I switched my batch to `claude-haiku-5-5`. What's the objection?**

On Claude Haiku 5.5, `max_tokens` covers more than the visible label. The model thinks by default, and its thinking counts toward `max_tokens`, so a limit sized for one word leaves no room for it. Anthropic's Python example of sentiment classification with the Message Batches API also asks for one word, and it allows 1024 tokens:

```python
params = MessageCreateParamsNonStreaming(
    model="claude-haiku-5-5",
    max_tokens=1024,
    output_config={"effort": "low"},
    messages=[{
        "role": "user",
        "content": f"Classify as positive/negative/neutral (one word): {text}"
    }]
)
```

That example keeps `max_tokens=1024` even with effort set to `"low"`. Give your Claude Haiku 5.5 requests similar headroom.